**Q: My understanding is that a warning sign about a rule's status doesn't end the redraft in claude-for-legal's policy-redraft skill. Claude goes and checks first. Do I have that right?**

A: Yes. When a red flag appears, such as a rule more than 12 months old, Anthropic's `/regulatory-legal:policy-redraft` skill tells Claude to investigate through a research MCP, through web search if that is enabled, or in the Federal Register docket. The things to look for are delays, stays, injunctions, rescission proposals, vacatur and amendments. If the check verifies that the rule is in force, Claude proceeds with the marked-up policy redraft. If it can't be verified, the skill calls for a `⚠️ RULE STATUS UNVERIFIED` banner instead.